**`McpSdkServerConfig` in the Python Agent SDK**

`McpSdkServerConfig` is the Python Agent SDK (`claude-agent-sdk`) type that configures an in-process MCP (Model Context Protocol) server. It is a `TypedDict` with three fields: `type`, which is always `"sdk"`, a `name` string, and `instance`, which holds the MCP Server instance itself. You create one by calling `create_sdk_mcp_server()`.

```python
class McpSdkServerConfig(TypedDict):
    type: Literal["sdk"]
    name: str
    instance: Any  # MCP Server instance
```